Managed Agents API, beta, all models: that support line for outcomes reads identically on each platform where it is listed. An outcome gives a Claude Managed Agents session a target and a grading rubric so the agent can revise its deliverable on its own. A developer comparing platforms finds no difference in listed API, status or model support among Claude Models on Google Cloud (Anthropic managed), Claude Platform on AWS and the Claude API.